A founder sketching an automation product has to decide whether to build everything on one AI model or let different jobs go to different ones. He looks for a company that faced the same choice.

Gradial, the enterprise marketing execution platform in Anthropic's case study, went multi-model from launch. Its architecture and agent harness include an orchestration engine that routes each task to the best-fit model for that customer's context, because some tasks need strong reasoning and instruction-following, some need speed, and some need memory.

The hardest part was tasks that demanded three things at once: following conditional instructions precisely, maintaining governance across long workflows, and authoring content within complex design systems. Co-founder Anish Chadalavada said, "Enterprises need a true agent harness for marketing that orchestrates across complex workflows at scale."